The Activity Feed of Anthropic's Compliance API can be consumed in two patterns. Window polling runs periodically and bounds each query with `created_at.gte` and `created_at.lt`. Cursor-driven incremental reading saves a cursor, meaning a position marker taken from one response, and passes it on the next request. The `Activity` objects returned are identical under both patterns. What differs is the state that the client persists between calls.